**Q: I'd like to look at the actual files inside a plugin version, not only its record. Can the Claude organization API give me those, and does the download show up anywhere?**

Use Download Plugin Version Archive, part of the Claude platform's beta organization Plugins API. It returns one version's `.zip` archive exactly as stored.

```
GET /v1/organizations/plugins/{plugin_id}/versions/{version}/content
```

As for visibility, downloads of Plugins that come from members' personal plugin marketplaces can be recorded on the Compliance API activity feed. Fetching the archive of such a Plugin may therefore leave an entry there.